**Pointwise rubric grading: inputs, output and fit**

Pointwise rubric grading uses a second Claude call as the grader. That call reads three things, the input, a single output and a rubric, and returns a score with a short explanation. It is appropriate when no baseline exists for comparison, or when an absolute number per case is wanted rather than a win rate. Typical targets are open-ended outputs such as summaries, explanations and drafted emails, which have clear quality criteria but no single correct answer.